**I already build `anthropic.MessageNewParams` values for normal Claude calls in Go. Can I drop them straight into a batch request?**

Not directly, because the type differs. When you use the Claude Message Batches API from the Anthropic Go SDK, the `Params` field of each request is an `anthropic.MessageBatchNewParamsRequestParams`, not an `anthropic.MessageNewParams`. Converting is mostly mechanical, since most fields are the same, including `Model`, `MaxTokens` and `Messages`:

```go
req := anthropic.MessageBatchNewParamsRequest{
    CustomID: "request-1",
    Params: anthropic.MessageBatchNewParamsRequestParams{
        Model:     "claude-opus-5-6",
        MaxTokens: 16000,
        Messages: []anthropic.MessageParam{
            anthropic.NewUserMessage(anthropic.NewTextBlock("Summarize climate change impacts")),
        },
    },
}
```

The messages themselves are still `anthropic.MessageParam` values, so the code that builds them carries over.